**My Zoom Video SDK bot will run in a Docker container with no sound hardware. How do I give it audio?**

On headless Linux such as Docker or WSL, the Zoom plugin's video-sdk/linux skill installs and starts PulseAudio, creates a virtual speaker and a virtual microphone with `pactl`, and writes `~/.config/zoomus.conf` with `system.audio.type=default` under `[General]`:

```bash
sudo apt install -y pulseaudio
pulseaudio --start

pactl load-module module-null-sink sink_name=virtual_speaker
pactl load-module module-null-source source_name=virtual_mic

mkdir -p ~/.config
cat > ~/.config/zoomus.conf << EOF
[General]
system.audio.type=default
EOF
```

There is also a route in code. As an alternative to the PulseAudio setup, you can use the SDK's `IZoomVideoSDKVirtualAudioSpeaker` and `IZoomVideoSDKVirtualAudioMic` interfaces.